The beta headers `managed-agents-2026-04-01` and `agent-memory-2026-07-22` can't be combined on a Claude Managed Agents memory store call. Memory stores are the beta feature that keeps agent memory across sessions. Sending the two values together returns a 400 error on the Claude API, Claude Platform on AWS, and Claude Models on Google Cloud (Anthropic managed). Code that sets beta headers explicitly on those platforms should replace `managed-agents-2026-04-01` with `agent-memory-2026-07-22` for memory store calls.